`stats.active_seconds` on a Claude Managed Agents (beta) session adds together the active time of each thread, so periods when threads overlap are counted for every thread involved. The similarly named `usage.active_seconds` measures something else: the cumulative time during which at least one thread was running, with concurrent activity counted a single time. The session's runtime cost is priced on the `usage` value. Check which parent object you are reading from before comparing the two numbers or relating either one to cost.